# Pre-release checklist for a TypeScript agent that streams tool calls

Work through these items before shipping a program that uses the Claude API's tool runner with `stream: true`.

**1. Confirm the imports and namespace.** The file imports `Anthropic` from `"@anthropic-ai/sdk"`, `{ betaZodTool }` from `"@anthropic-ai/sdk/helpers/beta/zod"` and `{ z }` from `"zod"`. The client comes from `new Anthropic()`, and the runner, a beta API, is called as `client.beta.messages.toolRunner(...)`.

**2. Match the tool definition to the installed SDK.** On `@anthropic-ai/sdk` 0.136.0 or later, `eager_input_streaming: true` goes among the `betaZodTool` options, next to `run`. An older release needs the spread form:

```typescript
const getWeather = {
  ...betaZodTool({
    name: "get_weather",
    description: "Get current weather for a location",
    inputSchema: z.object({
      location: z.string().describe("City and state, e.g., San Francisco, CA"),
    }),
    run: async ({ location }) => `72°F and sunny in ${location}`,
  }),
  eager_input_streaming: true,
};
```

**3. Do not treat the schema as a completeness test.** An input that `max_tokens` interrupted may still satisfy Zod. Check `stop_reason` on every turn that contains a `tool_use` block. Before 0.121.0, the SDK runs that turn's tools regardless unless your code exits the loop.

**4. Let `pause_turn` through.** It is as safe as `tool_use` and is no sign of truncated input. Releases from 0.121.0 resume it without help.

**5. Expect silence on truncated prose.** If `max_tokens` is reached in a turn that has only text, nothing throws. The loop simply ends, and the final message that the runner returns holds the partial text.